At four thresholds, 50%, 75%, 95%, and 100% of a budget, Claude admins who hold billing permissions get an alert by email. These notifications belong to pooled budgets, the Claude Enterprise feature under which a group shares one monthly amount. Anthropic names admins with billing permissions as the people who receive the emails, with the final alert arriving at the 100% mark.